**Telling Claude's own calls apart from script-triggered calls**

*PTC response has mixed blocks. How do I know which came from the model and which from its code?*

Look at the caller. With Programmatic Tool Calling (PTC) on the Claude API, Claude writes a script that runs in the code execution environment, and that script calls your tools. The Claude Cookbook's Python example from November 24, 2025, run on claude-sonnet-4-6, visualizes two cases:

- The Server Tool Use block that holds Claude's code has an ID starting with `srvtoolu_` (for example `srvtoolu_015GTpFmCbd2JPAQLAioB4Qb`) and the caller "direct".
- The Tool Use blocks triggered by that code have IDs starting with `toolu_` and the caller "code execution environment".

These caller strings are the labels printed by the cookbook's visualizer.